A freelance automation builder has installed the partner-built Zoom plugin from Anthropic's knowledge-work-plugins repository as a local Claude plugin. He wants a plan for an AI helper that works with a client's Zoom whiteboards, but he doesn't know what to type to start the planning or what to include.

The plugin's setup-zoom-mcp skill, which decides whether Zoom MCP fits a goal and produces a setup plan, is invoked as a slash command:

```text
/setup-zoom-mcp $ARGUMENTS
```

`$ARGUMENTS` stands for the text that follows the command, and the skill's argument hint says what belongs there: "<AI workflow or MCP use case>". So he describes his workflow in that position:

```text
/setup-zoom-mcp AI helper that works with a client's Zoom whiteboards
```